**Collecting Claude Code activity from every developer's terminal**

Priya runs platform engineering at a logistics company. She has been asking forty developers to paste their Claude Code activity into a shared spreadsheet, and she wants it in the monitoring stack that her team already runs.

The Enterprise Admin Console, where her organization sets how Claude Code in the terminal connects and behaves, has a field for this: **OTLP endpoint**, the address of an OpenTelemetry collector. Once Priya fills it in, Claude Code sends metrics and logs to that collector. The data travels directly from each developer's computer to the collector and does not pass through Anthropic.

Traces are separate. Claude Code sends them only if **Export traces** is on, so Priya turns that on when she wants them too. Not every session reports: a `claude ssh` session, for example, sends nothing to the collector.